Claude Haiku 4.5 appears in the Messages API listing for extended thinking on every platform, which no other model does. The Claude API, Amazon Bedrock, Claude Platform on AWS, Google Cloud and Microsoft Foundry all give it available status. Extended thinking is the legacy setting that defines a reasoning token budget. On the Claude API with the Python SDK it is written this way:

```python
client = anthropic.Anthropic()

response = client.messages.create(
    model="claude-haiku-4-5",
    max_tokens=16000,
    thinking={"type": "enabled", "budget_tokens": 10000},
    messages=[{"role": "user", "content": "What is 25% off $120?"}],
)
```